**Q: Does Anthropic have any training on making your own MCP server? And do I get something to show for finishing it?**

Yes. Claude Academy offers a course named "Build an MCP server", where MCP is the open standard that the server implements. The lessons come first, and the last of them is "Keep long-running MCP tools from timing out". After that lesson comes the course quiz. It is the only quiz in the course (labeled "Quiz 1 of 1") and is listed at 15 minutes. The item that follows the quiz is a completion badge, which is the final step in the course outline.